The next upgrade after a Docker Compose rollback of self-hosted Claude Managed Agents deletes certain session volumes, the on-disk storage for sessions' `/workspace` files. It removes the volumes of sessions that were archived, sessions that were deleted, and sessions lost when a database backup was restored. Having idle cleanup, the timed deletion of idle sessions' files, turned off doesn't prevent this. Copy those volumes before starting the upgrade.